**Q: I saw a Claude Sonnet 5 agent that broke its cache after compaction cost less than one that changed nothing. So cache breaks can save money?**

No, the two groups started from different settings. In Anthropic's August 24, 2026 triage-agent test on the Claude API (5-minute prompt cache, five sessions per arm, costs from the `usage` fields at list prices), the baseline kept the default effort throughout, changed nothing, and cost $0.81 per session. The arms that switched effort and added a tool began at low effort. The $0.75 arm, which made those changes right after the first compaction (context summarization), was cheaper because of its early low-effort requests and because two baseline sessions compacted a second time. Cache re-write costs for the two arms differed by under $0.01.